**Q: My understanding is that *Warhol* made "transformative use" a narrower argument. Does the claude-for-legal infringement triage treat it that way?**

It does. The infringement-triage skill in Anthropic's ip-legal plugin says that *Andy Warhol Found. for the Visual Arts, Inc. v. Goldsmith*, 598 U.S. 508 (2023), narrowed the scope of transformative use and is still being applied by lower courts. For that reason it tells Claude to flag the transformativeness analysis carefully. Transformativeness falls under the first fair-use factor of 17 U.S.C. § 107, the purpose and character of the use. The skill names *Warhol* as one of two recent fair-use touchstones; the other is *Google LLC v. Oracle America, Inc.*, 593 U.S. 1 (2021).